**How long does Claude's code wait for my tool?**

*Programmatic tool calling on the Claude API. Claude's code calls my export tool, which takes ten minutes. What's the limit, and what do I do about it?*

The code waits about 4 minutes for the result. Calls made from Claude's code can't be async, so a running result with a later follow-up won't work here.

Within those 4 minutes, send a final result whose content says that the work is still going:

```json
{ "type": "tool_result", "tool_use_id": "toolu_01", "content": "Export job 12 started and is still in progress" }
```

That result closes the call while your application keeps running the export. Claude then retrieves the output through a later tool call.